Over a weekend, most of the always-on machines that run Claude Code cloud sessions at a small fintech disappeared, and Omar, the systems administrator, found out on Monday. He wants a page when too few remain.

His machines form a fixed fleet of runners, the processes that execute sessions in a Claude Code self-hosted environment (public beta on Team and Enterprise plans). The Prometheus alert `ClaudeRunnersBelowFloor` fires at critical severity when fewer registered, scraped runners than the floor remain for 10 minutes.

```yaml
- alert: ClaudeRunnersBelowFloor
  expr: (count(claude_code_self_hosted_runner_info{namespace="claude-runners"}) or vector(0)) < 2
  for: 10m
  labels: {severity: critical, namespace: claude-runners}
  annotations:
    summary: "Runners registered and scraped: {{ $value }}, below the floor. Check the runner workloads first, then the scrape targets if all are running."
```

The `2` is the floor, and `claude-runners` should be replaced with his namespace. The rule is for fixed fleets only. With on-demand runners the count follows demand, so it would fire whenever demand is low.